**We've been retrying for ages. Every time we add a credential to a Claude Tag Bundle we get 503, and adding a repo fails the same way. I thought a 503 always goes away eventually?**

Usually it does, but this one may not, so stop retrying. If your organization stores data outside the US, the Claude Tag API (beta, Claude Enterprise organizations only) answers `503` every time you add a repository or plugin to a Bundle. It does the same when you add or update a credential or a domain entry. Your failing requests fit that pattern, so ask your Anthropic account team whether your organization's data is stored outside the US.